**Q: Our Claude for M365 deployment goes through Bedrock for some people and Foundry for others. What does each sign-in save, and do users have to refresh anything by hand?**

The add-in renews all of the following automatically:

- **Amazon Bedrock:** the user's Entra ID token and sign-in name, and short-lived AWS credentials.
- **Foundry through Microsoft Entra ID:** a short-lived Entra ID access token for the resource that your manifest's Entra scope names.
- **Microsoft sign-in managed from the Enterprise Admin Console:** a short-lived token from Microsoft Entra ID for your gateway or Foundry resource. For this sign-in, Microsoft's sign-in library keeps its tokens only in memory.

Each is the credential that Claude for M365 stores on the user's device for that sign-in method.